**Progressive disclosure of reference material on the Claude API**

Each request to the Claude API carries a prefix: the system prompt and tool definitions that come before the conversation. Progressive disclosure is the practice of putting only essential context in that prefix and keeping everything else within the model's reach, much as you would brief a colleague with just enough information for the decision at hand.

Large reference documents are the first candidates. The Claude Cookbook's cost optimization guide, published August 9, 2026, worked with an insurance claims agent whose system prompt embedded an underwriting manual of about 11K tokens. The guide removed the manual and exposed it through a custom tool named `read_manual`, described as "Look up a section of the underwriting manual." The tool takes a `section` argument, a section number or heading such as `4.2` or `Exclusions`, so Claude pulls one part of the manual only when a claim turns on a specific rule. The prefix fell from 13,462 tokens to 2,517, a saving of 10,945 tokens.

Retrieval has a price: whenever the manual is needed, fetching it costs a tool turn. Frequency of use therefore decides the design. When most calls consult the document anyway, leaving it in a system prompt covered by prompt caching, which reuses tokens on later calls instead of reprocessing them, is cheaper. The lookup tool wins when the reference context is large and rarely hit.

A shorter prefix is also not proof of a cheaper task. The model may spend more tokens hunting for deferred context than it would have spent reading that context upfront. The outcome depends on the shape of the agent's trajectory, meaning its sequence of turns and tool calls, and it should be validated against your own eval.